**Can I pick the starting model without hard-coding the whole model list in Claude Desktop on 3P?**

*We run Claude Desktop on third-party (3P) and like that model discovery fills the picker automatically. I just want everyone to start on Sonnet.*

Yes, from Claude Desktop 20.24353.0 onward. Leave `inferenceModels` (the explicit model list) unset and put the model's ID in `defaultModel`:

```json
{
  "defaultModel": "claude-sonnet-5"
}
```

New sessions then start on that model, and the picker keeps offering every model that discovery finds at your provider. Roll out the app update to your devices before you push this setting, because versions older than 20.24353.0 don't recognize the key.